**Signing in by DNS from an Ed25519 `key.pem`**

Suppose an Ed25519 key pair sits in `key.pem` and its public half is already published, and propagated, as the domain's apex TXT record. To log in to the official MCP Registry (currently in preview), print the key as text, take the three lines after `priv:`, strip spaces, colons and newlines, and hand the result to the publisher CLI. This route needs OpenSSL 3.0 or later, which on macOS means `brew install openssl@3` and invoking it in place of the system LibreSSL. The login step is `mcp-publisher login dns` with `--domain` and `--private-key`.

```bash
PRIVATE_KEY="$(openssl pkey -in key.pem -noout -text | grep -A3 "priv:" | tail -n +2 | tr -d ' :\n')"
mcp-publisher login dns --domain "${MY_DOMAIN}" --private-key "${PRIVATE_KEY}"
```